**Worked Example: A Newsletter and the Landing Page It Links To**

Suppose a marketer is promoting a product demo by email, with a link to a landing page. The `content-creation` skill in Anthropic's marketing plugin has a template for each piece. CTA means call to action.

*The newsletter.* She writes the subject line "See the new dashboard in action", which fits the template's limit of under 50 characters. The skill wants subject lines that create urgency or curiosity or state clear value. Her preview text complements the subject line without repeating it. The header, or hero, pairs a visual anchor with a one-line value statement. Below it sit 2-3 content blocks, each scannable and led by a bold intro sentence. "Book a demo" is the single primary CTA, made visually distinct. The footer holds the unsubscribe link, company info and social links.

Following the skill's email practices, she personalizes by name, company or behavior where she can, and keeps the copy scannable with bold key phrases, short paragraphs and bullets. She designs for mobile first, because the skill says most email is read on mobile. She also plans tests of subject lines, send times, CTA copy and layout.

*The landing page.* Her headline states the primary benefit in under 10 words, and a subheadline adds supporting context. The hero section combines those two lines with the primary CTA and an image or video. Next come 3-4 benefit-driven value propositions with icons or images, then social proof, which can be testimonials, logos, stats or case study snippets. An FAQ or trust signals handle objections. At the bottom, "Book a demo" appears again, since the template ends by repeating the primary CTA.